`client.messages.create` is called exactly once in `batch_moderate_messages`, the Python batch function in Anthropic's content moderation guide for the Claude API. Its `messages` parameter receives a list with a single user turn. The content of that turn is `assessment_prompt`, a string that already includes every message to evaluate along with the unsafe categories. Batching therefore takes place inside the prompt text.

```python
response = client.messages.create(
    model="claude-haiku-4-5-20251001",
    max_tokens=2048,
    messages=[{"role": "user", "content": assessment_prompt}],
)
```